# Troubleshooting: a `/ship` or `/steward` watch doesn't start or keeps pausing in Claude Code

A watch is the phase of `/ship` and `/steward` in which Claude repeatedly checks your pull request from the Claude Code session. It works on failing checks, merge conflicts, reviewer comments, and the findings of its review, and it pushes fixes to your branch. Both commands run in your local clone.

## Symptom: no watch begins

Check how the session is running. A watch never starts in any of these:

- plan mode
- `bypassPermissions` mode
- a background session

Next, compare your installed versions with the requirements:

| Component | Minimum |
| :- | :- |
| Claude Code, with GitHub | v2.1.333 |
| Claude Code, with GitLab, Bitbucket, or Azure DevOps | v2.1.348 |
| git | 2.38 |
| A watch on native Windows | Git for Windows, plus Claude Code v2.1.339 |

A native Windows user on v2.1.335, for example, meets the GitHub minimum for the commands but not the Windows minimum for a watch.

## Symptom: Claude stops until you respond

This is expected in Manual mode and in `acceptEdits` mode, where Claude waits at every prompt. Switch to auto mode if you want the work to continue while you're away.

## Before you get it running

Consider who has access to the repository. Anyone able to merge to the base branch or push to your branch can run programs on your computer with your credentials during a watch. Start one only when you trust all of those people.